**Do I need to keep the fingerprint of a revoked CA, or can I forget it once it's replaced? This is a Claude Enterprise MCP tunnel, mid domain/ID correction, and setup issues our server certificate.**

Keep it. When an Owner opens the correct tunnel's page (**Organization settings > Tunnels** in claude.ai) and finds your install's certificate authority (CA) fingerprint revoked under **Certificates**, replace the CA that setup created right away and record the old fingerprint.

The cleanup stage, revoking unused credentials, needs that old value in step 2, where you compare CA fingerprints with the wrong tunnel's installs, and in step 3, where an Owner revokes credentials on the wrong tunnel. Those two steps apply only when another tunnel is involved, for example when this install used its ID or tokens.